**Troubleshooting a Claude Code plugin marketplace**

These checks apply to `marketplace.json`, the file that defines a Claude Code plugin marketplace and lists each plugin as an entry.

**The whole file is rejected on older installations.** Search the entries for `engines`. Claude Code v2.0.15 through v2.1.75 reject all of `marketplace.json` as soon as one entry has that field, so supporting them means omitting it everywhere. The field states compatible Claude Code versions as a semver range and requires v2.1.323 or later:

```json
"engines": { "claude-code": ">=2.1.400" }
```

**One plugin is broken while the others work.** Each entry in `plugins` is validated on its own, so an invalid entry doesn't fail the marketplace. Inspect that entry rather than the top level.

**The top level may be incomplete.** Confirm the three required keys: the string `name`, the `owner` object, and the `plugins` array. An `owner` that has `email` or `url` but no `name` lacks its only required member.

**An archive download with an expiring credential doesn't work.** The entry field for this case is `headersHelper`, a command that prints the entry's archive-download headers. Verify three conditions: the output is one JSON object, the same entry sets `"strict": false`, and the user runs Claude Code v2.1.238 or later.

**A deleted plugin is still installed for users.** Look for the top-level boolean below. When it is `true`, a plugin removed from `plugins` is uninstalled on users' machines, although exceptions apply.

```json
"forceRemoveDeletedPlugins": true
```